**Empty constructor: where does the SDK look, and in what order?**

*`Anthropic()` in Python v2, `new Anthropic()` in TypeScript v1. No arguments. What gets read?*

Both Claude SDKs share one lookup order and use only the first match:

1. The `ANTHROPIC_API_KEY` environment variable.
2. The `ANTHROPIC_AUTH_TOKEN` environment variable.
3. The profile that `ANTHROPIC_PROFILE` names.
4. The workload identity federation variables.
5. The active profile on disk, meaning the one named in the `active_config` file, or `default` otherwise.

Later entries are not combined with an earlier one. The search happens only when your code supplies no credential. Once you pass one, such as `api_key` in Python or `authToken` in TypeScript, the client does not check the environment or the disk for another.